**Why Claude can't reach a custom connector on localhost**

Requests to a Claude custom connector originate from Anthropic's infrastructure, so an MCP server listening on `localhost` isn't directly reachable. Making it reachable carries a risk: the server becomes public, and the example lazy-authentication Express server, which defers sign-in to protected tools, ships `/authorize`, `/token` and `isTokenValid()` as stubs that accept anyone as signed in. Exposure should therefore last only for the test. The means of exposure is a public HTTPS tunnel, such as `ngrok http 3000` or `cloudflared tunnel --url http://localhost:3000`.